Responses to reviews are frequently signed by a company's owner, and association member listings often carry a named contact, which makes both useful for identifying a person at a prospective lead. Public filings that name officers and the team and about pages of company websites serve the same end. These four routes make up the approach to contact discovery without a data provider in lead-finder, a skill in Anthropic's Small Business plugin.